A product lead at a digital-asset startup is choosing an AI provider and wonders what a well-known crypto company concluded after its own evaluation.

Coinbase gave its verdict in a testimonial on Anthropic's Claude for financial services page. It said that Anthropic's multi-cloud solution "stands out for its scale, performance and security, aligning with our operational needs and customer expectations." On testing, Coinbase reported: "It exceeded our performance benchmarks and met all our security requirements, making it the ideal solution."

The company also voiced an expectation: "We think Claude will help Coinbase build solutions for different customer segments and bring a billion customers to the crypto economy." The product lead should read the benchmark result as Coinbase's report about its own tests, and the billion customers as a hope rather than an achieved number.